**A question to answer before writing a plugin deployment job**

Say a platform team wants an automated job to hand the support team a new plugin for Claude in Slack. The job would add the plugin to a Claude Tag Bundle, which loads plugins into Claude's sessions, using the Claude Tag API (beta, Claude Enterprise only). First the team should ask whether its organization can add plugins at all, since not all of them can. Storing data outside the US is one thing that places a customer among the organizations with restricted changes, which can be unable to add plugins.